**What `gen_ai.usage.input_tokens` covers when prompt caching is used**

*Quick one. Claude OpenTelemetry spans: is `gen_ai.usage.input_tokens` uncached input only, or everything?*

It already includes the tokens read from the prompt cache and the tokens written to it. A span, meaning one recorded step of a traced request such as a model request, can also carry cache usage attributes, but those tokens are part of the input figure. Adding them to it counts them a second time.

For a total, sum `gen_ai.usage.input_tokens` and `gen_ai.usage.output_tokens` on the API's `anthropic.model_request`, `anthropic.compaction` and `anthropic.session.outcome_evaluation` spans, and leave the cache attributes out. The same rule holds when you count from the Anthropic SDK's `anthropic.messages.create` `CLIENT` span for a request with no API spans.